**Q: As an engineer on a legacy codebase, I'm curious whether Supermetrics tried Claude on anything hard or only on greenfield work.**

Supermetrics started with the difficult material. Anthropic's case study says the marketing data company first tested Claude on its hardest internal problems, and the hardest was its own monolith, years of accumulated code for realtime data crunching. CTO Duleepa Wijayawardhana gave a measured assessment: "We can now use Claude against a very custom monolith with a fair amount of accuracy." Wijayawardhana also described Claude as reasoning over a sprawling code base in which a small change in one part might have unexpected effects elsewhere.